A script that Tomasz wrote loops over a list of marketplace IDs his colleagues sent him and applies one install default to all of them. Most calls succeed, but one fails with HTTP 403. That ID turns out to belong to a catalog a data analyst keeps for herself.

This is expected behavior of the Update Plugin Marketplace endpoint in the Plugins API, `POST /v1/organizations/plugin_marketplaces/{marketplace_id}`. It sets the default installation setting only for the organization's own plugin marketplaces, and a member's personal marketplace cannot be updated through it; such a request gets a 403. Tomasz should take the analyst's personal marketplace out of his list and run the script against the organization's marketplaces only. The Plugins API serves Claude Enterprise organizations, and the call requires an Admin API key with the `write:plugins` scope.